"Message Issues" is a troubleshooting page in the team-chat skill of the partner-built Zoom plugin, which lives in Anthropic's knowledge-work-plugins repository on GitHub. Its path is `partner-built/zoom-plugin/skills/team-chat/troubleshooting/message-issues.md`. The page covers two problems with Zoom Team Chat integrations. The first, headed "Messages Not Sending", deals with messages that fail to go out. The second, headed "Card Not Rendering", deals with cards that do not display.